Bookkeepers using a desktop reconciliation app say its assistant freezes on large jobs. The assistant runs on Claude Fable 5.2 through the Claude API, and the transcript pane was written to print each `text` block and skip everything else. The tool calls succeed, yet the pane stays blank until the final answer arrives.

Two things combine to cause this. Claude Fable 5.2 returns the notes it writes between tool calls as progress-update `thinking` blocks, which a text-only renderer discards. Those blocks are also empty while `thinking.display` keeps its default of `"omitted"`, so drawing them would not help by itself.

The app needs both changes. Set `display` to `"summarized"`, or to `"updates"` (beta, with the `thinking-display-updates-2026-08-18` header). Then have the pane render every non-empty `thinking` block that falls between tool calls.